**Q: I'm writing a Node.js client for Zoom WebSockets. Which libraries and handlers does the Zoom plugin's example use, and does it reconnect in the close handler?**

The quick-start example in the `setup-zoom-websockets` skill of the Zoom plugin for Claude uses `ws` for the socket and `axios` for the token request. It handles four socket events: `open`, `message`, `close` and `error`. Each message is parsed with `JSON.parse`, and a switch on `event.event` picks the handling. The `close` handler only logs, with a comment marking where to implement reconnection logic.

```javascript
ws.on('message', (data) => {
  const event = JSON.parse(data);
  switch (event.event) {
    case 'meeting.started':
      console.log(`Meeting started: ${event.payload.object.topic}`);
      break;
  }
});

ws.on('close', (code, reason) => {
  console.log(`Connection closed: ${code} - ${reason}`);
  // Implement reconnection logic
});
```